**Q: I remember `autoCompactWindow` on a subagent being ignored whenever `CLAUDE_CODE_AUTO_COMPACT_WINDOW` was set. Is that still so? Can I use it to give one subagent a bigger window?**

Your memory matches the old behavior, which Claude Code 2.1.312 changed on October 27, 2026. Before that release, a subagent's `autoCompactWindow` did nothing to a window set through the `CLAUDE_CODE_AUTO_COMPACT_WINDOW` environment variable. The update let the subagent's value bring that automatic compaction window down.

A bigger window is still not possible this way. The subagent's `autoCompactWindow` works in one direction only: it can lower the window that `CLAUDE_CODE_AUTO_COMPACT_WINDOW` sets, and it never raises it. A subagent value above the environment variable's window won't extend it.